Six pure virtual methods belong to `IAuthServiceEvent` and nine to `IMeetingServiceEvent` in the Zoom Meeting SDK for Windows, by the count in the Zoom plugin from Anthropic's knowledge-work-plugins repository. A class built on these interfaces needs all of them, including the WIN32-conditional ones wrapped in `#if defined(WIN32)`. The plugin's checklist gives these counts for the error `C2259: cannot instantiate abstract class`, whose accompanying note may flag a member such as `IAuthServiceEvent::onNotificationServiceStatus` as abstract.